**Q: How do I start an attack surface analysis with the Claude Security plugin? Tried it from a subfolder and it refused.**

That refusal is expected. The attack surface analysis in the Claude Security plugin for Claude Code covers the whole checkout, and it refuses to start in a subfolder, so open Claude Code at the repository's root. From there you have two ways to begin. You can type the command:

```
/claude-security:attack-surface-analysis
```

Alternatively, ask in plain words, for example "run an attack surface analysis of this repository". Both routes require that Claude Code was opened at the root of the repository.